Sorting two piles of log entries is the task facing the owner of a property-management chatbot. Tenant conversations run on Claude Fable 5.1, and quick questions go to Claude Haiku 5.5. She wants to know which entries mean her code is wrong.

Preserved thinking, the replay of Claude's earlier `thinking` blocks, yields two kinds of finding around a model switch. The first is routing: Claude Haiku 5.5 does not read Claude Fable blocks, so the Claude API drops them as `model_binding_mismatch`. That is a product decision. She can keep a chat on one model or accept those turns without the earlier reasoning.

The second is an edit that the switch triggers, such as stripping thinking blocks or leaving a fallback banner in `system`. That breaks the prefix check, which verifies that the conversation before a block is unchanged. Only this second kind is a bug in her harness.